**Three forecast error messages and a limit of five**

Three messages signal a failed forecast in the Ruby weather server from the Model Context Protocol (MCP) tutorial. "Unable to fetch forecast data for this location." means the National Weather Service points lookup gave no forecast URL. "Unable to fetch detailed forecast." means the request to that URL failed. "No forecast periods available." means the list was empty. Each arrives as a tool result marked as an error, built by the `error_response` helper, so the model can see what went wrong. A successful call returns at most 5 periods. This is the `get_forecast` tool, where `forecast_data` is the parsed forecast response:

```ruby
periods = (forecast_data.dig("properties", "periods") || []).first(5)
```